**Q: I allowlisted the Docker socket in srt on my Mac. Am I right that the same setting does nothing on Linux?**

Yes. The Anthropic Sandbox Runtime (srt) blocks Unix sockets by default on both platforms, but the settings behave differently.

On macOS, `allowUnixSockets` allowlists specific paths, such as `["/var/run/docker.sock"]`, and `allowAllUnixSockets: true` allows all sockets.

On Linux, `allowUnixSockets` is ignored because seccomp, the filter mechanism that does the blocking, can't filter by path. `allowAllUnixSockets: true` disables the seccomp blocking. The seccomp filters are for x64 and arm64 only, and if seccomp isn't available, sockets are unrestricted and a warning is shown.